A DevOps engineer at a retailer cannot rebuild her team's authentication to Claude until autumn. For now, four analysts and a nightly job all use one key that sits in the repository and has not changed since it was created.

Under a Defense Access grant in Anthropic's Cyber Verification Program, API keys are allowed until the Cutoff Date of December 15, 2026, but only if each key meets four conditions:

1. It is stored in a secrets manager or password manager.
2. It is assigned to a single person or workload.
3. It is kept out of source code.
4. It is replaced at least every 7 days.

Her team needs five separate keys, removed from the repository and replaced weekly. Anthropic may limit these keys' lifetime to 7 days and may disable API keys on the Granted Workspace from the Cutoff Date.